Filtering Security posture activities on `status == "accepted_risk"` alone would also match cases where nobody accepted anything. When an attestation ends automatically (`lapsed`), the Compliance API Activity Feed activity still carries the old `status`. The same applies to `control_failed`. To keep these automatic changes out of their alerts, Anthropic's accepted-risk and Failed-control rules both exclude the `system_actor` actor type, as the accepted-risk query does on its last line:

```sql
type == "org_security_control_attestation_updated"
AND status == "accepted_risk"
AND actor.type != "system_actor"
```